An aquarium-care advisor still runs on an Opus model released before 4.6, and its maintainer wants it to reason about water-chemistry questions before replying. He is about to copy the reasoning setting from a colleague's newer TypeScript project that uses Claude Opus 5.6.

The colleague's `thinking: {type: "adaptive"}` is meant for Fable, Mythos 5/5.1/5.2, Opus 4.6+ and Sonnet 4.6+. Claude models older than that group use a different configuration on the Claude API, one that enables thinking and gives it a token budget:

```typescript
thinking: { type: "enabled", budget_tokens: N } // N is the token budget
```

That line goes in the `client.messages.stream` request next to `model`, `max_tokens` and `messages`. It needs revisiting when the advisor moves to a newer model: Claude Opus 5.6, Claude Sonnet 5.6 and Claude Opus 5.5 accept only adaptive thinking and return a 400 for `budget_tokens`.